**Are developers limited to Anthropic's PowerPoint, Excel, Word and PDF Skills?**

No. Those four are the pre-built Agent Skills in the Claude API, each adding specialized expertise to what Claude can do, but they are not the only Skills possible. A team whose work depends on knowledge particular to its field can put that domain-specific expertise into a Skill it builds itself. Skills made this way are called custom Skills, and examples showing how to build them are collected in the Agent Skills Cookbook.